Rate-Limited Requests is one of the features of the Usage page in the Claude Console, at platform.claude.com/usage. It lets a user review the API requests that were blocked because they hit rate limits. Like the rest of Usage and Cost reporting, it is visible to people who hold the Developer, Billing, or Admin role.